**Q: So the cheap configuration from Anthropic's first retail search comfortably passed its final check, correct?**

Not comfortably. In that tau2-bench retail search (September 6, 2026, using the Claude API skill's `hillclimb` command), the winner was Claude Sonnet 5 at `low` effort plus one prompt edit. Three fresh confirmation runs on the 57 held-out tasks gave 74.3%, against 76.0% for the Claude Opus 5 starting point.

That result stayed inside the 2-point band set beforehand by only 0.14 of a task. It landed below the 43-of-57 floor that the search had registered for its own verdicts. Consistency dropped too: the winner's five runs spanned 42 to 46 passes out of 57, while the starting configuration's runs spanned 43 to 44.